**To get total cache writes in the TypeScript Agent SDK, I just add the 5-minute and 1-hour fields, correct?**

Adding them can leave you short. In `ModelUsage`, the per-model usage type from result messages, `cacheCreationEphemeral5mInputTokens` counts cache-write tokens with a 5-minute lifetime and `cacheCreationEphemeral1hInputTokens` counts those with a 1-hour lifetime. The total lives in a separate field, `cacheCreationInputTokens`. It already contains both of those counts, and it can be larger than their sum.

Read `cacheCreationInputTokens` when you want the overall figure, and don't add the two lifetime fields on top of it, because that would count them twice. The lifetime fields suit a breakdown by duration. Both are optional and need Agent SDK v0.3.311 or later, while `cacheCreationInputTokens` is a required field.